Host and device metadata, such as terminal type and workspace paths, is one of two categories that OpenTelemetry logging for Cowork and Claude Code reports and that Compliance API sessions lack. The second category is token usage and cost. Neither local sessions (on users' machines) nor remote sessions (in the cloud) carry either kind of data for Claude Enterprise organizations. Usage and cost have a second home in the Claude Enterprise Analytics API.